Before rolling out a Flutter package for the Zoom Video SDK, a developer should check the package's actual version fields and regard the archive's filename as a separate piece of information. The two have been seen to differ: one local archive was named as `2.4.0`, yet `pubspec.yaml` and the changelog pointed to `2.3.10`. That recommendation comes from the Video SDK Flutter troubleshooting notes of the partner-built Zoom plugin in the anthropics/knowledge-work-plugins repository.